The portfolio-rebalance-review skill of Anthropic's Claude for Financial Advisors plugin keeps its written file silent about portfolio analytics that were skipped because the advisor didn't agree to a save. No figure is marked pending, no gap line appears and no substitute figure is computed. The Data Note, the Executive Summary and the memo all leave the omission unmentioned, since a line about it would tell a reader something is still owed when nothing is. The only explanation is a single line in chat, in the close of Step 6.